**Why the old stack comes back up mid-upgrade**

Database and volume names are read from the old containers, so those must be running before the names can be recorded. When Compose reports that `CMA_PG_USER` is missing during an upgrade of self-hosted Claude Managed Agents, run `docker compose up -d` in the old Compose directory, followed by this line with the new directory's full path:

```bash
sh "<new-directory>/keep-names.sh" && cp .env "<new-directory>/"
```

The copy replaces the new `.env`, so reapply new-release edits to any file you overwrote. Still in the old directory, proceed to the step that stops the old stack and starts the new release.